An on-call engineer named Tom has two questions about Claude in his team's Slack channel. Which systems can it reach from here? And did the morning digest actually run today? He has been scrolling through channel history to guess.

Both answers are on the channel's Claude Tag Configure page on claude.ai, which opens from the **Configure** link in the footer of any Claude reply in the channel.

The **Tools and access** tab lists the channel's resolved connections and any allowed domains. As a channel member, Tom can see those two lists, but he can't change them there.

The **Scheduled tasks** tab lists the channel's routines, meaning the work Claude does on a schedule. Each routine appears with its schedule, its status, and its last run, so Tom can see when the digest last ran without searching through messages.